# Decision guide: the MCP App view works, but Claude ignores its app tool

An app tool is a tool that an MCP App registers in a view, one rendered instance of the app's UI in Claude. Use this guide when the view renders, no exception is thrown, and Claude still doesn't use a registered tool. Four questions cover the causes.

**1. Did one message both open the app and request the change?** For the first view in a conversation, Claude receives the tools only with the following message. Retry in two messages: one that asks Claude to open the app and names the connector, then one that asks for the change.

**2. Is any `inputSchema` a plain object?** `app.registerTool`, from `@modelcontextprotocol/ext-apps`, can't convert JSON Schema or the `{ name: z.string() }` shape used by server tools. The view's `tools/list` response becomes an error, and the view's remaining tools are invisible to Claude as well. Supply a schema object from your schema library, or use the `onlisttools` and `oncalltool` handlers.

**3. Is the view over a limit or out of reach?** For example, more than 64 tools in one view, or more than 1 MiB of tool definitions as JSON, leaves Claude unable to use any of the view's tools. Reach depends on the view coming from a remote connector and being loaded in the page the user has open.

**4. Does the organization or conversation have app tools?** They aren't available everywhere. If the first three questions turn up nothing, your organization may not have access. The rest of the view continues to work in an organization without app tools, so keep the app usable without them.